**Comparing the Two Response Objects for Chat Files in the Claude Compliance API**

The Claude Compliance API defines one object for describing a chat file and another for confirming its deletion. Both concern the path `/v1/compliance/apps/chats/files/{claude_file_id}`.

| | `FileRetrieveResponse` | `FileDeleteResponse` |
|---|---|---|
| Purpose | File metadata | Response for deleting a file |
| Number of fields | Nine | Three |
| Field to read for the file's ID | `id` | `claude_file_id` |
| Status of `id` | The file ID | Deprecated |

The `id` rows deserve attention, because the same name has a different standing in each object. In the delete response, `id` always equals `claude_file_id`, and `claude_file_id` is the field to use. The third field there is an optional `type` whose default is the constant "claude_file_deleted".

The retrieve response carries much more, and its fields fall into groups:

- **Identity:** `id`, the date-time timestamp `created_at`, and `filename`, a display name that is null if not set.
- **Attachment:** `claude_chat_ids` and `message_ids`, both arrays of strings. A single file can be referenced by several messages, and those messages can belong to several chats.
- **Preferred downloadable variant:** `mime_type`, `size_bytes` and `md5`. An example of a `mime_type` is 'application/pdf'. Files with no downloadable content, such as code-interpreter outputs, may have null for it. `size_bytes` holds a number only if the size is known.
- **Labels:** `purview_sensitivity_labels`.